Reviewing a colleague's agent demo, a finance manager wants to know where the hiring analysis comes from and how it travels back to the main assistant. The demo follows the Chief of Staff Agent example in Anthropic's claude-cookbooks repository, whose `flow_diagram.md` lays out the expected flow.

The work happens in the Financial Analyst, a subagent (a secondary agent handling delegated work) that the Chief of Staff reaches through the Task tool. Once asked to analyze hiring impact, the Financial Analyst executes the Python script `hiring_impact.py` and receives the analysis results from it. It then generates a report and returns its findings to the Task tool. The Task tool passes these subagent results back to the Chief of Staff. To trace the analysis, the manager can follow that chain in reverse: Chief of Staff, Task tool, Financial Analyst, `hiring_impact.py`.